**Once I've chosen a result in an eval-based Claude API latency search, is its list of changes locked?**

It can still be edited, in either direction, by the check that removes each kept change once and adds each left-out or not-yet-evaluated change once.

A kept change comes out if removing it changes nothing measurable on what it targets, on the principle that fewer changes is better. An added change goes in if it helps.

When a helpful addition goes in, you have a new result, so the check repeats on it. It repeats once; you don't loop until nothing moves. Suppose a change cut from the combinations for budget reasons turns out to shorten the wait: include it, then run the removals and additions one more time.